**Inference hooks: what can my server actually decide?**

Allow or deny, in real time. With Inference hooks in a Claude Enterprise organization, your AI security server (the HTTPS service Anthropic calls for a verdict) rules on each governed request and each covered file. Governed requests are the inference requests behind a user's conversation or session. Covered files are the uploads that file checks apply to. File checks are in beta, need **Check files** turned on, and reach only some uploads on claude.ai.

Those two verdicts are the only ones. Rewriting or redacting a prompt is not supported. Your server has to answer within the verdict timeout that your organization configures, which is 5 seconds by default.